# Handoff memo to the incoming platform admin

We moved to Claude Code 2.1.295, released October 8, 2026. These notes cover the parts you now own.

**Gateway upstreams.** An upstream is a service, such as Amazon Bedrock or the Anthropic API, that the Claude apps gateway sends inference to. This release allowed an optional `models` list on each one. Before editing a list, remember that a model left off is never sent to that upstream, even when the gateway is failing over. An entry may contain one `*` as a wildcard.

**Haiku 4.5 traffic.** You may see Haiku 4.5 requests from sessions that run another model. Background requests behind the gateway were switched to Haiku 4.5. If the gateway does not serve it, they use the session's model.

**Tracing a request.** Successful inference responses gained a `request-id` header, which makes `request_id` in Claude Code telemetry line up with the gateway's audit log. Find the `inference` audit event that way, then give the provider's support team its `upstream_request_id`, the ID from Bedrock, the Anthropic API or whichever upstream handled the call.

**Self-hosted runner.** Sessions no longer receive these variables from the runner:

```
CCR_AUTO_MODE_ALLOW
CCR_AUTO_MODE_ENVIRONMENT
CCR_AUTO_MODE_SOFT_DENY
```

**Claude Tag roles.** When adding a channel manager would move that member to Custom roles, the admin settings ask for confirmation first, a step this release added. Check what the person can reach before accepting, because the move can remove their other access.